**`scores.tsv` is a derived file**

`scores.tsv`, found under `trajectory/` in a `/claude-api hillclimb` working directory, tabulates an eval of a Claude-powered app across rounds. Rows are cases, columns are rounds, and a cell is the case's mean score on the primary metric. The report builder generates it from the `results.jsonl` files, and the full and lite builders do so identically. Because the runner never writes it, the table cannot drift from the results.